An infrastructure engineer runs some of his company's Claude sessions on a runner pool that the company hosts itself. Those sessions are started by staff in Slack, and he wants to know whether they show up when transcripts are retrieved, or whether hosting them in-house leaves them out.

They show up. The Compliance API's remote session endpoints return transcripts of Claude Tag sessions started in Slack, and this includes sessions on a self-hosted runner pool. The place to look is the set of remote session endpoints in the Compliance API.

This coverage is in beta, as Anthropic announced on November 3, 2026, and it applies to Claude Enterprise organizations. For the engineer's company, an Enterprise customer, Slack-started Claude Tag sessions on its own runner pool come back through those remote session endpoints.